The Slack-sized summary is the short output format of the vendor-agreement-review skill in Anthropic's claude-for-legal commercial-legal plugin. It runs to two lines and a link, and it is meant for the moment when someone asks "is this okay?" in a channel. Its template lists the counterparty, the agreement type, a verdict, issue counts by severity color, a link to the full review and the person whose approval is needed:

```
[Counterparty] [type] — NEEDS WORK. 1🔴 (uncapped liability §8.2), 2🟠. Full review: [link]. Needs [GC] approval.
```